**We're on premium CKEditor 5. Am I right that the CKEditor plugin in the Claude marketplace handles that too, and not just the free version?**

Yes, you have that right. The plugin's listing on the Plugins page of the Claude marketplace (claude.com/marketplace/plugins) reads: "Install, configure, and integrate CKEditor 5 (free and premium) in any JavaScript project." Premium is named explicitly alongside free. According to that description, the plugin addresses three tasks, namely installing CKEditor 5, configuring it, and integrating it into your project. The scope given is any JavaScript project, and the version named is CKEditor 5.